**`ant beta:user-profiles` output has no enforcement fields. Wrong command?**

Probably, yes. Use `ant user-profiles`. Some releases of the beta namespace in the Anthropic CLI and SDKs add a user profiles beta to the `anthropic-beta` header on their own, and with that beta the Claude API leaves `enforcement_status` and `enforcement_actions` out of user profile responses. The same switch applies in each SDK:

| Language | Replace | With |
| --- | --- | --- |
| Python | `client.beta.user_profiles` | `client.user_profiles` |
| TypeScript | `client.beta.userProfiles` | `client.userProfiles` |
| C#, Go | `client.Beta.UserProfiles` | `client.UserProfiles` |
| Java | `client.beta().userProfiles()` | `client.userProfiles()` |
| PHP | `$client->beta->userProfiles` | `$client->userProfiles` |
| Rust | `client.beta().user_profiles()` | `client.user_profiles()` |
| CLI | `ant beta:user-profiles` | `ant user-profiles` |